`fallback` blocks and `usage.iterations` entries record the chain of handovers in a Claude API response under server-side fallback, the beta that retries a refused request on another model. When a fallback model answers, `content` holds one `fallback` block for each model that declined. `usage.iterations` lists a `message` entry for each declining model, then a `fallback_message` entry. When every model declines, the response has one `fallback` block for each handover, the iterations keep the same pattern, and `stop_reason` is `refusal`.